**What stands between Claude's code and the company's systems?**

Farah, a network engineer, is drawing a map of how a Slack request to Claude ends up querying the company's monitoring service. She needs to know which component decides whether a call goes out, and who operates it.

In Claude Tag that component is Agent Proxy, the network boundary between the sandbox (the isolated environment where Claude works on a thread) and everything else. When work needs something outside the sandbox, the request crosses Agent Proxy, which checks it against the rules an admin configured. It decides whether the request proceeds and what credential, if any, travels with it. GitHub API requests and git operations are an exception to those destination checks.

Anthropic runs Agent Proxy for Anthropic-hosted environments. It is separate from a self-hosted Agent Proxy, which an organization runs in its own network, so Farah's map should name which one applies.